Ranking models by how few platforms omit them from mid-conversation effort changes yields a clear winner and two runners-up. One runner-up is missing solely from Amazon Bedrock's three-model list (it does appear under `bedrock-runtime`): Claude Sonnet 5.6. The other is missing solely from Microsoft Foundry (hosted on Azure): Claude Fable 5.1. The model with no omissions, present in every platform's beta list for per-message effort on the Messages API, is Claude Opus 5.5.